**Q: Same MCP server is configured in several places. Which definition does Claude Code pick?**

Claude Code connects to a duplicated MCP (Model Context Protocol) server once, using the highest-ranked definition in this order:

1. Local scope (private, current project)
2. Project scope (`.mcp.json`)
3. User scope (private, all your projects)
4. Plugin-provided servers
5. claude.ai connectors

The last two swap places in `claude -p`, Agent SDK and VS Code sessions, where claude.ai connectors outrank plugin-provided servers. A server your organization supplies through the `managedMcpServers` managed setting sits above the entire list, on Claude Code v2.1.259 or later.